`scan_pending` and `registration_pending` both describe work that the Claude Enterprise Plugins API has not finished, at different stages. `scan_pending` comes with `409` and means that the version's `content_scan` reads `processing`; retry once the scan finishes. `registration_pending` comes with `503` and means that the files have been stored, but the plugin's skills could not yet be made available to members.